Searching and fetching the web through the Claude API while staying eligible for Zero Data Retention (ZDR) comes down to a version choice. A publisher whose site Claude fetches might still keep the URL's parameters, however the tool is configured. Newer tool versions (`_20260209` onward) qualify only once dynamic filtering, their code-based result filtering, is disabled with `"allowed_callers": ["direct"]`. The versions that qualify without that setting are the basic ones: `web_fetch_20250910` for fetching and `web_search_20250305` for searching.